A hand-made Managed Agents agent can stall on a self-hosted environment in the anthropics/claude-quickstarts sandbox demos: its session stays in `running` and makes no progress, and the container reports that the `repl` tool is `not owned by this runner`. Seeing a stray `repl` line is harmless if the agent keeps working afterward, and pinned agents sometimes log one too. The stall comes from a missing tools pin, one that the files shipped in `agents/` do carry: `tools: [{type: agent_toolset_20260401}]`.